**`session.thread_created`**

`session.thread_created` is the Claude Managed Agents (beta) event that signals a new thread in a multiagent session. A thread is the context-isolated event stream in which one agent works. Besides `session_thread_id` and `agent_name`, the payload has a `workflow_run_id` field. For a thread that belongs to a dynamic workflow run, a mechanism suited to work with many pieces such as hundreds of documents, the field holds that run's id. For any other thread it is `null`.